Organization-level limits add to the endpoint limits of Claude Managed Agents (beta). The endpoint limits cap create requests at 300 per minute and read requests at 1,200 per minute for each organization. Two more kinds of limit also apply: spend limits and usage-tier rate limits. A capacity plan for Managed Agents therefore has four things to consider, and the two endpoint figures cover only half of them.